Grace Lindqvist, a budget analyst, opened Claude Desktop on her agency laptop, looked for a password box, and called the help desk when a short code appeared and her browser jumped forward.

What she saw is the normal sign-in for Claude for Government. Choosing **Sign in with your organization** makes the app ask the Claude for Government host to begin a sign-in. The app then displays the pairing code it gets back and opens the host's sign-in page in the default browser.

In the browser, Grace enters her agency email address. The page forwards her to the sign-in service and then to her agency's identity provider. Once she has signed in, she acknowledges the system-use notification, checks that the code in the browser is the same as the one in the app, and approves.